The destructive way out costs an extra step. With Anthropic's Terraform provider, a Slack channel that will stay in Claude Tag is released in a single apply once its `removed` blocks are in place. A channel that will be removed from Claude Tag, permanently losing its data there, needs a first apply to lift a safeguard and a second to destroy the resource. That safeguard is deletion protection on the `anthropic_beta_claude_tag_slack_channel` resource. Access to the beta Claude Tag API is limited to Claude Enterprise organizations.